**Our planning board has a ticket saying "Claude Opus 4.7 shuts down April 16, 2027." Is that a hard date?**

It is a floor, not a scheduled shutdown. The commitment for Claude Opus 4.7 (`claude-opus-4-7`) is that retirement will happen no sooner than April 16, 2027, so the model will not be retired before that day. The commitment does not name that day as the retirement date. The model's lifecycle status is Active (legacy): it is still available, but it is no longer the current Opus model, which is Claude Opus 5.6. A more accurate ticket would read "earliest possible retirement: April 16, 2027." Anthropic's model deprecations page tracks lifecycle status and retirement commitments for every Claude model.